`zoomSdk.config()` is the first call in the quick start of the Zoom plugin's Immersive Experiences guide, which builds custom meeting layouts with the Zoom Layers API. The code imports `zoomSdk` from `@zoom/appssdk`, then passes a list of eight capabilities and the version `'0.16'`:

```javascript
import zoomSdk from '@zoom/appssdk';

await zoomSdk.config({
  capabilities: [
    'runRenderingContext', 'closeRenderingContext',
    'drawParticipant', 'clearParticipant',
    'drawImage', 'clearImage',
    'getMeetingParticipants', 'onParticipantChange'
  ],
  version: '0.16'
});
```

The list holds two rendering context capabilities, two draw and clear pairs, and two capabilities concerning the meeting's participants.